**Do I need custom logging to catch calls to deprecated Claude models?**

*I assumed I'd have to add middleware that records the model name on every Claude API request. Is there something simpler?*

Claude Console can export an audit of your API usage for this. Open the Usage page at https://platform.claude.com/spending/api-usage, click **Export**, and read the CSV that downloads. It breaks usage down by API key and by model.

Look for any model that Anthropic lists as Deprecated, meaning that it still works but is no longer recommended. The key shown with that model points you toward the part of your application that still calls it. Use the result to decide which updates to make first, before the retirement date, because requests fail once a model is retired.